Not every tool call is necessarily yours to execute when you implement your own self-hosted worker for Claude Managed Agents (beta) on the Environments Work endpoints. The worker is limited to the calls permitted by the permission policy of the session. Each result it produces has to travel back as an event, and two event types serve that purpose: `user.tool_result` and `user.custom_tool_result`.